**Which Cargo feature gets Claude API calls into OpenTelemetry, and where do the spans go?**

The feature is `opentelemetry-0_33`. Once it's on, the Anthropic Rust SDK (in beta) emits one span, OpenTelemetry's record of a single operation, for each request it makes. Those spans go to the OpenTelemetry tracer provider that your application registers, so setting up and registering that provider is your app's job. Turn the feature on like this:

```bash
cargo add anthropic --features opentelemetry-0_33
```

For the setup details, read the `telemetry` entry in the crate's reference at https://docs.rs/anthropic.